A spreadsheet-cleanup agent is being written for Amazon Bedrock, and its developer leaves the approval setting off both toolsets, expecting the defaults she remembers from the Claude API.

Claude Managed Agents permission policies, which control which tool calls can run, are available on Amazon Bedrock in beta for all models. The defaults there are different. On Bedrock, an agent toolset or MCP toolset that a request sends with no permission policy gets `auto`, where the server determines whether to allow the call, deny it or ask you. Where `auto` isn't available, the toolset gets `always_ask`, and each call waits for approval.

What she remembers is the Claude API behavior: the agent toolset defaults to `always_allow` and MCP toolsets to `always_ask`. On Bedrock, her application should be ready to answer calls evaluated as `ask` from either toolset by sending `user.tool_confirmation` events.